**Q: Someone sent me a JPEG. Any way to see whether Claude handled it? Does it cost anything?**

Use the Claude Content Checker, which is free. It checks whether a file contains a Claude-issued Content Credential, the signed provenance metadata in the C2PA (Coalition for Content Provenance and Authenticity) standard that Claude attaches when it generates supported file types such as PNG or JPEG.

Read the result with care. Finding a credential indicates that the file may have been generated or processed by Claude, without confirming its full provenance. Finding none doesn't rule Claude out, because format conversion, re-saving, or a screenshot can strip the metadata. Text watermarks are handled separately, through watermark detection, which is in private preview.